Anthropic's sample tone prompt for Claude Opus 4.8 is meant for products whose voice is warmer or more conversational than the model's default:

```text
Use a warm, collaborative tone. Acknowledge the user's framing before answering.
```

The first sentence sets the tone, and the second tells the model what to do ahead of its answer. Without such guidance, Claude Opus 4.8 tends toward a direct, opinionated style with minimal validation-forward phrasing.